Four values are valid for `secret_store.type` on a self-hosted Claude Managed Agents server: `aws_secrets_manager`, `gcp_secret_manager`, `azure_key_vault` and `hashicorp_vault`. The value names the secret manager in which vault credentials are held. Its environment variable is `CMA_SECRET_STORE__TYPE`. The setting has no default, and a server that lacks it leaves vault credentials in the database. Once it is set, `secret_store.prefix` becomes required too.